After a merger, a car-sharing company must move its fleet agent from Amazon Bedrock to Microsoft Foundry. The agent relies on Claude's tool arguments matching their schemas, and the lead developer fears that this enforcement is missing or experimental on the new platform.

The enforcement comes from strict tool use, enabled with `"strict": true` on a tool definition. It is a stable feature on each of these platforms:

* Claude API
* Amazon Bedrock
* Amazon Bedrock (bedrock-runtime)
* Claude Platform on AWS
* Claude Models on Google Cloud (Anthropic managed)
* Claude Models on Google Cloud (Google managed)
* Microsoft Foundry

Both the old and the new home are on the list with stable status, so the fleet agent can keep relying on strict tools. The agent needs a model that supports the feature, such as `claude-opus-5-6`, and the schema guarantee holds when the stop reason is `tool_use`.